**Five Zoom Rooms dashboard endpoints, three scopes**

Five Zoom Rooms endpoints on the Zoom dashboard are covered by three granular OAuth scopes, because two of the scopes each serve two calls. The two "top 25" endpoints have similar names but different scopes. Get top 25 issues of Zoom Rooms shares `dashboard:read:issues_zoomroom` with Get issues of Zoom Rooms, whereas Get top 25 Zoom Rooms with issues shares `dashboard:read:list_zoomrooms` with List Zoom Rooms. Get Zoom Rooms details has `dashboard:read:zoomroom`. Each scope ends in `:admin` or `:master`, as recorded in the granular scopes reference of the partner-built Zoom plugin in Anthropic's knowledge-work-plugins repository.